A birdwatching app's assistant gets three typical requests. One asks for a single species profile. Another plans a weekend route by checking sightings, trail access and tide times across twenty reserves. The third looks for rare species in a year's worth of sighting records. The developer wants to know which of these deserve something other than ordinary tool calls on the Claude API.

Programmatic tool calling, where Claude composes tool calls into a script that runs in the code execution container, suits two situations. The first is chaining many tool calls, as in the route plan, because each standard call is a round trip that adds latency and tokens. The second is large intermediate results that should be filtered before reaching the context window, as with the sighting records: the script filters them, and only its final output returns to Claude. The species profile fits neither case, so standard tool use covers it.